# Decision guide: which Claude Code limit fits the concern?

Claude Code 2.1.361 (January 6, 2027) added several ways to bound what Claude spends, writes and sends. Choose by what you want to control.

**Total monthly spending across an organization.** Use the monthly spend limit for the whole organization, which the release added to the Claude apps gateway. Weigh its effect before choosing the amount: when the limit is reached, Claude stops for everyone. Log events give advance notice, reporting when the organization's limit or a group's shared budget is nearly used up.

**One person needs more room to spend.** That request goes to a Claude apps gateway admin. The release added `/usage-credits` in the terminal so that a user can ask the admin for a higher spend limit.

**Commands that write to hosted repositories.** Use the `WriteToRepository` permission rule, added for the macOS sandbox. It can ask before, or deny, what commands write to GitHub, GitLab, Bitbucket, Gitea and Forgejo. To target public repositories, write:

```
WriteToRepository(*, visibility:public)
```

**Long conversations between Claude Code sessions.** In a cloud environment, `CLAUDE_CODE_CROSS_SESSION_LOOP_GUARD` changes the limit on long exchanges between sessions. The same version also added the `crossSessionLoopGuard` setting, with a matching `/config` option, for letting long exchanges, bursts and repeated messages between your own sessions through.